Tomás maintains an open-source networking library and has a photocopy of his passport saved, ready to prove who he is so Claude can help him validate reported vulnerabilities. The copy won't be accepted. To verify as an individual for Anthropic's Cyber Verification Program (CVP), he needs a valid government-issued photo ID as a physical document: a passport, driver's license, state or provincial ID card, or national identity card. He also needs a phone with a camera, since he may be asked to take a live selfie. As an individual, he can apply for the Defense Access tier. If he were verifying on behalf of an organization, he would need those same items plus the organization's legal name, address, and business registration number.